Showing what a company's stock is worth takes several charts in Anthropic's outline for an equity research initiation report. A heat map presents the discounted cash flow (DCF) sensitivity analysis, and a waterfall moves from the present value of cash flows to equity value. Peers appear in a scatter plot of growth vs. multiple and in grouped bars of valuation multiples. A range chart called the football field and bars of price target scenarios with upside and downside finish the group. All belong to Valuation, pages 31-34 of the initiating-coverage skill's `report-template.md` in anthropics/financial-services.